An energy monitoring company has archived the private link between Claude and its meter readings service. The team intends to reuse the same cluster and server for a fresh setup later, and the engineer is about to close the ticket with the old secrets still in place.

One step of removing a Claude Enterprise MCP tunnel remains after archiving: deleting the stored credentials. The purpose is to keep a new install from using the old certificate authority (CA) again. This has to be done on every install, with the install's own cluster context, name, and directory. Helm installs hold the credentials in Kubernetes Secrets, and Docker Compose installs hold them in `data/`.

The engineer also kept a backup copy of those credentials. When no install uses the CA, any such backup should be deleted as well.